**Surely the PAT for publishing to the MCP Registry needs repo access so the registry can look at my server's code?**

No. Give it no repository scopes at all, because the MCP Registry never reads or writes your code. With GitHub Personal Access Token (PAT) authentication, the registry has one thing to check for an organization: your role in it. It confirms that you are an **Owner** before granting the organization's namespace. Grant the smallest permission that allows this role check and nothing more. On a classic token that is the `read:org` scope; on a fine-grained token it is Organization permissions → Members → Read-only. The workflow then uses it through `./mcp-publisher login github --token ${{ secrets.MCP_GITHUB_TOKEN }}`. The registry is in preview.